A platform engineer wants to adjust settings for individual browser actions, one at a time, and is looking for the types that his wrapper library has to cover. The Claude Messages API defines a separate config override object for individual tools in the browser toolset, each holding the overrides of the one tool it is named after. These include:

- `BrowserMiddleClickConfig` for `middle_click`
- `BrowserMouseMoveConfig` for `mouse_move`
- `BrowserNavigateConfig` for `navigate`
- `BrowserNewTabConfig` for `new_tab`
- `BrowserReadConsoleConfig` for `read_console`
- `BrowserReadNetworkConfig` for `read_network`

In these six names, the tool's words are capitalized and joined between `Browser` and `Config`. A config object is distinct from the tool's input type: `BrowserNavigateInput` carries the `url` of a call, while `BrowserNavigateConfig` holds the config overrides for `navigate`. He maps each tool name to its own config type.